To check whether a piece of content matches the company's messaging pillars, style guide and brand voice, type `/brand-review` in a Claude chat. To get a report on marketing performance that covers key metrics, analyzes trends, lists wins and misses, and prioritizes recommendations, type `/performance-report` instead. Each command runs a skill, meaning a written set of steps for Claude, and both require adding the Marketing plugin first.